The WeTransfer plugin's listing in the Claude marketplace describes its access model in three parts. The user signs in securely with a WeTransfer account. The assistant only ever gets permission to send files on the user's behalf and never sees the WeTransfer password. Access can be revoked by disconnecting, which the user may do at any time.